A bike-share operator wants a short checklist before its Claude API agent starts returning deposits. The supervisor's approval comes through an async tool, meaning that Claude keeps working while the call runs and the result shows up later.

The application has two jobs for a risky step like this one. First, it refuses the payout call until its own records show that the approval or check passed. Those records come from the supervisor or the checking system, not from anything in the conversation. Second, it takes the step's values from its own records. The tool accepts an ID and the code looks up the payee, or the code checks the value against a list that the operator keeps.

Each job covers a different gap. The first blocks a payout that is early or rests on a fake approval, and the second keeps a payee in Claude's call from being used as given.